The Kotlin client from the Model Context Protocol (MCP) "Build an MCP client" tutorial does three things in order when it starts. It connects to the MCP server whose path was given on the command line, it lists the tools that the server makes available, and it opens an interactive chat session. Within that session the user enters queries, sees tool executions and gets responses from Claude.